**Q: We made some personas a while back and honestly they've never affected a single decision. Does Anthropic's synthesize-research skill have anything to say about why personas go wrong?**

A: It names your situation directly. Among the common persona mistakes listed in the `synthesize-research` skill of Anthropic's product-management plugin is "personas without implications," and the skill says that a persona that does not change any product decisions is not useful. Two other mistakes on its list may also be worth checking. Fictional personas are made up from assumptions rather than research data. Static personas are never updated as the product and market evolve, which would apply if yours haven't been revisited since they were written.